To keep requests small, the developer of a library-catalog agent filters out any blank pieces of the model's reply before sending book-search results back. On Claude Opus 5.6 (`claude-opus-5-6`), the follow-up request returns a 400 error.

The blank pieces are `thinking` blocks, which are empty by default on Claude Opus 5.6. When code returns tool results through the Messages API, it must echo the assistant message exactly as received, empty blocks included. Thinking blocks that are edited, reordered, or partly dropped return a 400 error.

The filter has to go. In Python, the whole content list is appended untouched before the tool results are added:

```python
messages.append({"role": "assistant", "content": response.content})
```

Any cleanup for the screen belongs in display code, while the history sent to the API keeps the original blocks in their original order.